**`conversation_id` in Ruby `request_options`**

`conversation_id` attaches an OpenTelemetry conversation ID, a string such as `"conv_42"`, to a single Claude API request made with the Anthropic Ruby SDK. It is supplied per call: the method's `request_options:` argument holds an `open_telemetry` hash, and `conversation_id` is a key in that hash.

```ruby
message = client.messages.create(
  model: "claude-opus-5-6",
  max_tokens: 1024,
  messages: [{role: "user", content: "Hello, Claude"}],
  request_options: {open_telemetry: {conversation_id: "conv_42"}}
)
```